**Porting my worker from Python to Go. What replaces `async_mcp_tool()`?**

*It serves an internal MCP server's tools from a self-hosted sandbox, and a TypeScript port may follow.*

In Go, use `mcp.NewBetaTools()`. A Claude Managed Agents (beta) worker needs two helpers: one converts the MCP server's tools into runnable tools, and the other supplies the built-in toolset that you register them alongside.

| SDK | Convert MCP tools | Built-in toolset |
| --- | --- | --- |
| Python | `async_mcp_tool()` | `beta_agent_toolset_20260401()` |
| TypeScript | `mcpTools()` | `betaAgentToolset20260401()` |
| Go | `mcp.NewBetaTools()` | `agenttoolset.BetaAgentToolset20260401()` |

Both sets go through the `EnvironmentWorker` factory for tools, which is `tools` in Python and TypeScript and `ToolsFunc` in Go.